A freelance developer tries a review agent on a sample repository with two deliberately planted bugs. His output lists three findings, and he wonders whether something went wrong and what a healthy first run looks like.

The Claude Cookbook recipe "Build a scheduled repository reviewer" (Python Claude Agent SDK, published August 26, 2026) recorded its cold run, the first run with no `resume` set. It ended with `subtype=success` after 10 turns and 3 denials and attempted three tools:

```text
RUN-1 session=2d83a97b-27ff-403e-a067-2fb5b6474d9b subtype=success turns=10 denials=3 cost_usd=0.0278 tools_attempted=Glob,Read,StructuredOutput
VERDICT: concerns
```

That run printed one finding per planted defect: F1 for the missing zero guard in `app/math_utils.py`, and F2 for `app/config.py` printing the process environment. One defect can split into more than one finding in other runs. His three findings are fine as long as the run succeeded, the verdict is `concerns` and both defects are covered.